A ceramics seller has heard that Claude can now put small custom panels on a phone screen, but she cannot think of what to ask for.

Anthropic's December 14, 2026 announcement of Claude's Home Screen widgets showed four examples. A meeting prep widget shows what to know before the next meeting, with a button to join. A launch countdown counts down to a team's next launch and lists the remaining tasks. A store orders widget, on Android, lets the user scroll through orders and ask Claude questions about them. A retro pickleball scoreboard tracks wins and losses.

The store orders example is closest to her work, provided she uses Android. Anthropic published its prompts and said that users can start with the same ones, though their widgets may look different.